**I've used `--no-mention` on a group with the Telegram plugin for Claude Code, and ordinary messages still never arrive. I suspect Telegram itself is filtering them before my config matters. Is that it?**

Yes. Telegram bots default to a server-side privacy mode that delivers only @mentions and replies from groups. That matches the plugin's default `requireMention: true`, so normally you never notice it. `--no-mention` asks for every message, which means privacy mode has to be turned off as well:

1. Message @BotFather on Telegram.
2. Send `/setprivacy`.
3. Pick your bot.
4. Choose **Disable**.

Without that step, Telegram never delivers those messages, regardless of what your local config says.